`mcp.allowed_hostnames` is the list in the YAML settings file of self-hosted Claude Managed Agents that names the Model Context Protocol (MCP) hosts the server may connect to. Each hostname must be exact, and an entry doesn't cover its subdomains. When the file already has an `mcp` section, edit that one.

```yaml
mcp:
  allowed_hostnames:
    - mcp.example.com
```